# How a Workload Identity Federation rule matches a JWT

Workload Identity Federation (WIF) lets a workload exchange a JSON Web Token (JWT) from its own identity provider for a short-lived Anthropic access token. A federation rule governs the exchange, and the rule's `match` block decides whether Anthropic accepts the incoming JWT. Four matchers are available, and they combine as a logical AND: the token has to pass each matcher that is filled in.

`subject_prefix` is compared with the `sub` claim. The name suggests prefix matching, but a plain value has to equal `sub` exactly, with the same letter case. Ending the value with `*` turns it into a prefix test, in which `sub` must start with the characters before the asterisk.

`audience` looks for one exact string in the `aud` claim. When `aud` holds an array, a single element equal to that string is enough.

`claims` maps claim names to required values. Its keys are top-level claim names and its values are exact strings. Nested, numeric, boolean, list and map claims need the fourth matcher.

`condition` holds an expression in Common Expression Language (CEL) that has to evaluate to `true`. The expression sees a single variable, `claims`, which is a map of the whole decoded claim set, with nested objects available as nested maps:

```text
claims.sub.startsWith("repo:acme-corp/") && claims.ref in ["refs/heads/main", "refs/heads/release"]
```

Every rule needs at least one of `subject_prefix`, `claims` or `condition`. Anthropic refuses an empty `match` block and also refuses one that sets only `audience`, as a guard against rules that would admit every token an issuer produces.